**Why a delegated worker doesn't know what was said earlier**

If a main agent built with the Claude Agent SDK for Python delegates a job, the worker begins without the conversation history. Its only input is the prompt in the call that launched it, `Task(subagent_type="...", prompt="...")`, and it works inside a separate, isolated context window. Only the main agent has the history. The worker is created when needed, finishes, hands back a single answer and is thrown away. The SDK's name for this short-lived worker is a sub-agent.